For a museum's exhibit-label assistant, curators want to read just the words the agent writes, with nothing about tools or status mixed in. The C# front end already loops over everything the session emits and needs to pick out the prose.

With Claude Managed Agents (beta), the agent's text arrives in the session's event stream as a `BetaManagedAgentsAgentMessageEvent`. Its `Content` is a list of blocks. Take each block's `Value`, keep the ones of type `BetaManagedAgentsTextBlock`, and read their `Text`:

```csharp
await foreach (var e in stream.Enumerate())
{
    switch (e.Value)
    {
        case BetaManagedAgentsAgentMessageEvent message:
            foreach (var text in message.Content.Select(b => b.Value).OfType<BetaManagedAgentsTextBlock>())
                Console.WriteLine(text.Text);
            break;
    }
}
```

Here `stream` is the result of `client.Beta.Sessions.Events.WithRawResponse.StreamStreaming(session.ID)`, opened before the curator's request was sent.